Failed trigger attempts leave a trace in Claude Managed Agents (beta), just as successful ones do. Whenever a deployment (an agent on a cron schedule) is triggered, by its schedule or by a manual run, the attempt is recorded. A success points to the new session through `session_id`, while a failure reports `error.type` instead. These records are called deployment runs, the object is `deployment_run`, and their IDs start with `drun_`.